# Decision guide: which Inference hooks frame should hold your rule?

Inference hooks (Claude Enterprise only) send signed requests called frames to your AI security server, which replies allow or deny. Prompt, tool call and file frames all reach one endpoint with the same headers and signature, and `type` tells them apart. Pick the frame by what the rule must see.

**To judge what Claude is asking a tool to do,** use the tool call frame (`"tool_call"`). It lists the calls with their arguments and has the prompt frame's top-level fields. Plan for an all-or-nothing outcome: a denial aimed at one call covers every call in that frame.

**To judge what a tool returned,** use the prompt frame. Tool call frames never hold results. A result is visible only once it is sent back to Claude, normally in a `tool_result` block, though Claude Code and Cowork can deliver one in a `user` message's `text` block if it arrives while Claude is working on something else. Some results become placeholders or are left out.

**To stop an upload,** use the file frame (`"file"`). It arrives before the file is stored or reaches Claude, and its single verdict decides that upload. File checks are in beta and require **Check files** to be on; only uploads that a check covers trigger a frame, and **Test connection** doesn't. Expect a `file` object here, with neither `messages` nor `model`.

**To connect frames to each other,** know what each identifier offers. A tool call frame repeats the prompt frame's `session_id` where one is set, while its `request_id` is separate and opaque. On a file frame, `session_id` is whatever conversation identifier the app sent, or `null` without a session. It proves neither that the conversation exists nor that the member owns it, so keep it out of your rules.